**I was added late to a 40-message negotiation thread. Can Claude catch me up, and how would I know the summary is right?**

Claude for Outlook can summarize it. The add-in reads the whole conversation, every reply and forward included, and tells you what has been decided, what remains open, and who owes what. Try "What's been decided and what's still open?" or "Who owes what on this thread?"

Verification is built into the answer. Each claim cites the specific email it came from, and selecting a citation opens that message in Outlook, so you can compare any statement with the original wording.